# Test plan: a PDF extraction Skill for Claude Haiku, Sonnet and Opus

**Subject.** An Agent Skill, meaning instructions in a `SKILL.md` file that Claude reads when relevant. The part under test is this section, which includes Python code:

````markdown
## Extract PDF text

Use pdfplumber for text extraction:

```python
import pdfplumber

with pdfplumber.open("file.pdf") as pdf:
    text = pdf.pages[0].extract_text()
```
````

It costs about 50 tokens. The verbose alternative, about 150 tokens, explains what the PDF format is, argues for pdfplumber and mentions installing it with pip. The short form assumes Claude already knows about PDFs and about how libraries work.

**Scope.** The Skill is planned for three models, so all three are tested. A Skill is an addition to a model, and how well it works depends on the model underneath. Tests rely on real usage.

**Question for each run.**

| Model | Profile | What to check |
|---|---|---|
| Claude Haiku | Fast, economical | Is there enough guidance? |
| Claude Sonnet | Balanced | Is the Skill clear and efficient? |
| Claude Opus | Powerful reasoning | Does it avoid over-explaining? |

**Known risk.** Wording that works perfectly for Opus might need more detail for Haiku, so a good Opus result does not replace the Haiku run.

**Goal.** One set of instructions that works well on all three models.